**Limiting turns with `disable_parallel_tool_use`**

`disable_parallel_tool_use` belongs in the `tool_choice` parameter of a Claude API request. Given the value `true` alongside the `computer_toolset_20260801` toolset, it restricts each response to at most one member `tool_use` block, meaning one desktop action such as `left_click` or `screenshot`. Without it, Claude often sends several actions in a single turn as a batch. Use the setting when your agent loop is able to run only one action for each round trip to the API.